**Same model, different token usage across two product modes**

A coding product offers two modes built on Claude Sonnet 5. In one, the user submits a task once and leaves; in the other, the user exchanges several messages with the agent in real time. Token counts and behavior might not match between them. The first mode is an autonomous, asynchronous agent with a single user turn, the second is an interactive, synchronous agent with multiple user turns, and differences between these designs are possible.